**Q: With kids involved, surely flagging too much is harmless compared with missing something? Does MagicSchool see it that way?**

MagicSchool treats both errors as costly. Keanon O'Keefe, Senior Product Manager for AI Trust, Safety, and Quality at the K-12 AI platform, said that flagging the wrong issues or unnecessary concerns "creates noise, erodes trust, and risks missing a true concern." He added that when incorrect alerts requiring rapid response reach designated action channels, the reputational harm extends well beyond noise. O'Keefe also described the opposite failure: missing a dangerous message prevents a teacher or administrator from addressing the student and intervening quickly and appropriately. In his account, over-flagging is itself one of the ways a true concern can be missed.